**Two developers, two layouts**

Ravi and Elin share an office. Ravi lives in the command line and would rather not use a graphical chat. Elin likes the chat but wants it beside her code, not occupying an editor tab.

The Claude Code VS Code extension has a setting for each of them. `claudeCode.useTerminal` defaults to `false`; when Ravi turns it on, Claude launches in terminal mode instead of the chat panel.

Elin needs `claudeCode.preferredLocation`, which decides where Claude opens. Its default, `panel`, means an editor tab, and the other value is `sidebar`. She searches VS Code's settings for the full name and picks `sidebar`. She could also run **Claude Code: Open in Side Bar** from the Command Palette, after which Claude Code opens in that place by default.